**Our RTMS bot summarizes short Zoom meetings fine on a free OpenRouter model, but the long ones break. What's likely going on, and how do we fix it?**

A likely cause is the model's context limit, which caps how much text it can take in at once. The Zoom plugin's RTMS AI integration guide, in the anthropics/knowledge-work-plugins repository, lists context limits as a limitation of free OpenRouter models (Gemma, Qwen, DeepSeek) and warns that long transcripts may fail because of them.

The guide's suggested solution is to "Chunk transcripts, summarize incrementally." In practice, that means splitting the meeting transcript into smaller pieces and building the summary step by step as each piece is processed, so the full transcript never has to go to the model in a single request.